**Q: The self-hosted Agent Proxy for Claude Code lives on our network, so nothing from our sessions goes to Anthropic, correct?**

That is mistaken. Anthropic states that, although the self-hosted Agent Proxy for Claude Code runs in your network, some session data still reaches Anthropic. That data includes request details, and those details can contain cookies or API keys. The proxy, a Linux program announced in beta on December 18, 2026, also checks each request with Anthropic's servers before it adds your credentials to allowed requests. Its purpose is to let Claude Code sessions on your self-hosted runners use your internal APIs and tools without being given your services' credentials. It does not keep all session data inside your network.